**Our Claude Code marketplace entry and the plugin's own `plugin.json` have different descriptions. I assumed the plugin's file always wins. Which one do people see?**

For display fields, the marketplace entry wins. Seven display fields can be set in both places: `displayName`, `description`, `author`, `homepage`, `repository`, `license`, and `keywords`. Users see them in plugin listings and details, before and after install.

The choice is made field by field. Whenever the entry in `marketplace.json` sets a field, users see that value even if `plugin.json` has a different one. When the entry leaves a field unset, the `plugin.json` value shows instead. One limit applies before install: Claude Code can read `plugin.json` at that point only for entries with a relative-path source, so other source types show just the entry's fields until installation.